A reseller of Claude access keeps a side spreadsheet that matches Anthropic's customer IDs to company names, sales regions and account managers. Its operations lead, Hana, wants those labels stored on the record itself.

A Claude API user profile, the record of an entity that a platform serves, has two fields for this. `name` is the entity's real-world name. For a profile with `access_type` `passthrough`, meaning a company the platform resells Claude access to, it is that company's name. It reads `null` until the platform supplies one. `metadata` holds arbitrary key-value pairs: at most 16, with keys up to 64 characters and values up to 512 characters.

```bash
curl https://api.anthropic.com/v1/user_profiles \
    -H 'Content-Type: application/json' \
    -H 'anthropic-version: 2026-10-21' \
    -H "Authorization: Bearer $ANTHROPIC_API_KEY" \
    -d '{
          "access_type": "passthrough",
          "name": "Northwind Ferries",
          "metadata": {"region": "north", "manager": "hana"}
        }'
```

Both fields come back on the returned `UserProfile` object.